**We're setting up Claude API access for three new internal apps. Does it matter for cost tracking whether they get separate keys?**

It decides whether you can measure each app at all. Both Usage and Cost Analytics endpoints can be scoped with `api_key_ids[]` or `workspace_ids[]`, which isolates a project only where projects are already separated that way:

```
GET /v1/organizations/analytics/usage?api_key_ids[]=<key id>
GET /v1/organizations/analytics/cost?workspace_ids[]=<workspace id>
```

Three apps on one key in one workspace show up as blended traffic, so per-project keys or workspaces are a prerequisite for measuring a project's spend. Set them up before launch. A Claude Enterprise organization can't split reports by API key or workspace, so these per-key and per-workspace reads don't apply there.